# Chat versus the command channel in the Zoom Video SDK for Windows

Apps built on the Zoom Video SDK for Windows have two ways to send something to other participants. The Windows API reference in the partner-built Zoom plugin lists chat messaging under `IZoomVideoSDKChatHelper` and custom signaling under `IZoomVideoSDKCmdChannel`.

| | Chat | Command channel |
|---|---|---|
| Interface | `IZoomVideoSDKChatHelper` | `IZoomVideoSDKCmdChannel` |
| Send to everyone | `sendChatToAll(message)` | `sendCommandToAll(command)` |
| Send to one user | `sendChatToUser(user, message)` | `sendCommand(user, command)` |
| Delete | `deleteChatMessage(msgId)` | none listed |
| Stated rate limit | none listed | 60 messages per second at most |

Both interfaces pair a broadcast method with a method that targets a single user, and the single-user chat is a private message. They differ in two ways. Chat messages can be removed, and `canChatMessageBeDeleted(msgId)` returns a `bool` so the app can check delete permission. Commands are capped at a maximum of 60 messages per second.

On the receiving side, a chat arrives as an `IZoomVideoSDKChatMessage` in the `onChatNewMessageNotify` callback. The object identifies itself through `getMessageID()` and carries its text in `getContent()`. `getSendUser()` and `getReceiverUser()` return the `IZoomVideoSDKUser*` on each end, and `getTimeStamp()` returns a `time_t`. Two boolean methods describe the message further: `isChatToAll()` says whether it was sent to everyone, and `isSelfSend()` says whether the local user sent it.